**Exit codes 2, 130 and 143 of `claude plugin eval`**

Exit code 2 from Claude Code's `claude plugin eval` (v2.1.269 or later) marks a partial run: either the `--max-cost-usd` ceiling was hit, or your credential was rejected before or at the first run. The JSON result is still written, with `partial: true` and the reason. Exit code 130 means the command was interrupted, and partial results are written. Exit code 143 means it was terminated, for example by a CI timeout.